**Opus 5 as the seat-based Enterprise default in Claude Code**

Opus 5 became the default model for seat-based Enterprise subscriptions in Claude Code 2.1.251, which was released on August 28, 2026. The change brought those subscriptions into line with other premium plans. It concerned the default model, and the plan type that the release named was specifically the seat-based kind of Enterprise subscription.